Only the producing account, or an account linked to it, can reuse `thinking` blocks from Claude Haiku 5.5, Claude Fable 5.2, Claude Mythos 5.2, Claude Opus 5.6 or Claude Sonnet 5.6. Claude Sonnet 5.5 has the same restriction, which Claude Haiku 5.5 inherits. For the two 5.6 models, direct observation is still missing. When blocks from the first three models cross to an unlinked account, the Claude API and (where offered) Google Cloud Vertex AI name the cause `organization_binding_mismatch` in the drop report that the beta header enables. This restriction is account binding.